An immunologist spends much of his week moving between reference databases, and he relies on PubMed, UniProt, and GEO in particular. He would like Claude to be connected to them while he works.

Anthropic offers life sciences plugins for this purpose. Adding the plugins connects Claude to databases like PubMed, UniProt, and GEO, so all three of his regular resources are among the named examples. Anthropic pointed life sciences researchers to these plugins in its December 15, 2026 announcement that Claude Science, its product for scientific research, was moving from a standalone app into Claude on web and desktop. The step for the immunologist is to add the life sciences plugins, since they are what provides the connection.